Claude Code can keep exporting OpenTelemetry data even though the computer has `CLAUDE_CODE_ENABLE_TELEMETRY` set to `0`. That happens when the developer is signed in to an organization whose Enterprise Admin Console defines a collector: the export is switched off only through the console's JSON. The computer's own telemetry address, protocol, resource attributes, and content settings are replaced, and no other collector receives data, although a local `OTEL_LOG_ASSISTANT_RESPONSES` value of `0` continues to apply within limits. The console field that triggers all this is **OTLP endpoint**.